**Does `first_id` point to the first member of the whole Workspace?**

*I've been treating `first_id` in the Claude API's List Workspace Members response as the very first member overall. But it changes between pages. Is that a bug?*

No, the change is expected. `first_id` is the first ID in the `data` list of the response you are holding, so it describes the current page and not the complete membership. Its use is backward navigation: pass it as the `before_id` query parameter and the endpoint returns the previous page.

```
GET /v1/organizations/workspaces/{workspace_id}/members?before_id=<first_id>
```

Keep in mind that `first_id` is typed as string or null, so your code should handle the null case before building that URL.